To stop people from reading a Claude chat that was shared openly on a Free, Pro, Max, or Ultra plan, a user can set the "Share" menu to Private or go to Settings > Privacy and use Shared chats. Access ends right away, and this can be done whenever the user likes. Anything another person has already copied, captured in a screenshot, or archived stays where it is, because turning off a public link only disables that link on claude.ai.